**`high` is a shared default with unequal meaning**

`high` is the default effort level on both Claude Sonnet 5 and Claude Sonnet 4.6, where effort is the Claude API parameter that balances intelligence against token spend. The shared label does not imply equal intelligence. As a rough guide for migration:

| Claude Sonnet 5 | Comparable Claude Sonnet 4.6 level |
|---|---|
| `medium` | `high` |
| `high` | `max` |

The mapping is approximate.